**What kinds of requests is the Stack Internal plugin meant to run a lookup for?**

Two kinds, according to the component named `search` that the Stack Internal plugin from Stack Exchange, Inc. includes. Its description on the Claude marketplace reads: "Search Stack Internal when the user asks about their organization's knowledge, policies, technical decisions, or documentation, or explicitly asks to look something up in Stack Internal."

The first trigger depends on the topic: a question about the knowledge, policies, technical decisions or documentation of the user's own organization. The second depends on a direct request, where the user asks for something to be looked up in Stack Internal. Because the description joins the two with "or", a question about an organization's policy qualifies even when the user never names Stack Internal.